An on-call engineer looks after a service that routes Zoom events for many customer organizations. After a restart the service has no tokens, and a resent event has triggered the same action twice.

Both problems appear in the rivet-sdk skill of the partner-built Zoom plugin (anthropics/knowledge-work-plugins), which names two risks for a Rivet multi-tenant event router. The first is using only an in-memory token store, which loses tokens on restart. The scenario instead specifies external token and state stores alongside the Rivet modules.

The second is missing idempotency for retried webhook events. Idempotency means that handling the same event again has no further effect, so a retry does not repeat the action. The router's flow ends by persisting audit and retry state. The engineer moves tokens to an external store and makes webhook handling idempotent.